**Troubleshooting: the OneLogin mapping is fixed, but Claude logins still fail**

These entries apply to Claude Enterprise plans and Console organizations using OneLogin SCIM provisioning, after the SCIM and SAML email mappings have been aligned and a full sync has finished. Two kinds of leftover account explain many remaining failures. A *ghost account* is a seat that was provisioned with the wrong email and can never be used. A *rogue free account* is a free personal Claude account that someone created by accident while the mismatch was active.

**SCIM shows the new email, yet the person cannot log in.**
Look for a rogue free organization or a ghost account. Then clear the browser cookies and try again.

**New logins return an out-of-seats error.**
Ghost accounts may still be in the organization. Once they fill every contracted seat, new logins fail even though the mapping is now right. Contact Anthropic Support to have them deprovisioned.

**Ghost accounts are gone, but the person has no seat.**
People with the corrected email may need to be re-invited or re-provisioned after the removal.

**Re-adding someone returns "Invite domain not allowed."**
The organization's domain may not be verified in Claude. Contact Support.

**Some people ended up on free personal accounts.**
This can happen when organization creation was unrestricted before the fix. Ask Support to remove those accounts. To keep it from recurring, turn on "Restrict organization creation" in the organization's Identity and access settings.